Customer-owned storage on Amazon S3, part of the Enterprise Frontier Safeguards (EFS) beta, depends on three resources in the customer's cloud account: the bucket, its encryption key, and the roles that give Anthropic access. If something deletes one of them, the bucket stops working. The account must therefore have no automation that deletes them. Check with the team that manages the account, because some test accounts have a cleanup job.